Improving `/code-review` in Claude Code from real evidence follows a find, test, and fix sequence. It begins with a test set made of pull requests whose bugs were fixed later, which Claude collects and saves. Next, each of those pull requests goes through `/code-review` in the state it had at merge time. Last, you write a rule in `REVIEW.md` that targets the bugs the review overlooked and repeat the test to check its effect. Claude leads you through this sequence the first time you run `/eval-builder`, a command in public beta.